# Operations checklist: what to log around Claude API calls in Java

Before a service built on the Anthropic Java SDK goes live, check that it records enough to diagnose a bad request.

**1. A handler exists for SDK exceptions.** Every failed request surfaces as a subclass of `AnthropicException`. A dropped connection produces one, and so does an error response from the API. They are unchecked, so code that never catches them still compiles. Look for the handler yourself during review.

**2. Error responses are separated from other failures.** `AnthropicServiceException` is the class that each exception for an API error response extends. Catching it gives access to the response headers through `headers()`.

**3. Header values are treated as lists.** The call `e.headers().values("retry-after")` returns a list of values for that header, and the log format should allow for that.

**4. The request ID is captured.** A raw response, requested with `withRawResponse()`, is an `HttpResponseFor<Message>` from `com.anthropic.core.http`. Calling `requestId()` on it reads the `request-id` response header and returns an `Optional<String>`.

**5. Reports to Anthropic carry that ID.** Put it in any report about a specific request.

The following code passes checks 1 to 4, where `params` holds the message request:

```java
try {
    HttpResponseFor<Message> message = client.messages().withRawResponse().create(params);
    Optional<String> requestId = message.requestId();
    System.out.println("request-id: " + requestId.orElse("none"));
} catch (AnthropicServiceException e) {
    System.out.println("API error, retry-after: " + e.headers().values("retry-after"));
} catch (AnthropicException e) {
    System.out.println("Request failed: " + e);
}
```

The first `catch` block handles error responses from the API. The second receives the remaining failures, such as a connection failure.